**The tool runner on Claude Platform**

The tool runner is an SDK abstraction that can take the place of an agentic loop written by hand, meaning the code that keeps running tools and feeding results back to Claude. The tutorial "Build a tool-using agent" reaches it over five rings, each a complete program that adds exactly one concept. The developer first writes the loop manually and then replaces it with the tool runner. Any ring can be copied into a fresh file and will run without code from earlier rings.